**Q: If I don't give my Claude API fallback entry its own token limit, it just inherits the `max_tokens` from the main request, correct?**

Correct. In the Claude API's beta Messages API, each entry in `fallbacks` (a `BetaFallbackParam`, one substitute model tried when the requested model declines for policy reasons) has an optional `max_tokens` field. Leave it out, or set it to `null`, and the fallback attempt uses the request's `max_tokens`. Give it a number, and that number replaces the request's value for the attempt on that entry's `model` only.

```json
"fallbacks": [
  {"model": "<first-substitute>", "max_tokens": 2048},
  {"model": "<second-substitute>", "max_tokens": null}
]
```

Here the first attempt uses 2048, and the second uses whatever `max_tokens` the request itself sets.